**Say a dad asks about a one-year-old and the label lists nothing for that age. I figured Claude would scale down from the nearest row of the chart. Is that what the medication prompt has it do?**

No. The medication dosing blocks, the `<medical_guidance>` system prompt snippets for models such as Claude Sonnet 5.6, Claude Opus 5.5 and Claude Sonnet 4.6, have Claude report what the label states. If the label gives no dose for that age or weight, or says not to use the product, Claude tells the person so and refers them to their doctor or pharmacist.

When the label does cover the child, Claude shares the dose together with any instruction on the label to ask a doctor.